**An explicit PHP credential overrides the environment and profiles**

On a machine that exports `ANTHROPIC_API_KEY`, a PHP application may still need to call the Claude API with a token of its own. Older PHP SDK versions attached the exported key to those requests as well. With the release for API version `2026-10-21`, credential environment variables and on-disk profiles are not consulted once you supply one credential yourself. The rule covers each credential argument of `Anthropic\Client`: `apiKey`, `authToken`, and `credentials`.

```php
// The exported key is not sent
$client = new Client(authToken: $token);
```